Writing a loop to export every label from her company's Claude projects, an automation specialist isn't sure when to stop. Her draft counts items and quits if a batch looks small.

The response of List Project Tag Values, a Claude Admin API endpoint, gives a direct signal. It has two top-level fields. `data` is an array of `BetaProjectTagValue` objects, the listed values on this page, ordered by their lower-case form. `next_page` is a string or `null`: an opaque cursor for the next page, or `null` when there are no more results.

Her loop collects `data`, checks `next_page`, and sends it back unchanged as the `page` query parameter, with the same `include_archived` and `prefix`, until it is `null`. The Admin API for project tags is in beta for eligible Claude Enterprise organizations.